Lars handles releases for an online bike shop and has three Claude Code skills. One ships code to production, one records background about the team's naming habits, and one is an everyday helper. He wants to start the first himself and leave the second to Claude alone.

Invocation control in the `SKILL.md` frontmatter, the YAML block at the top of the file, covers all three cases. The skills reference in the claude-code-setup plugin lays them out. By default, both the user and Claude can invoke a skill, which suits general-purpose skills like his helper.

For side effects such as deploy or send, this setting lets only the user invoke the skill:

```yaml
disable-model-invocation: true
```

For background knowledge, this setting lets only Claude invoke it:

```yaml
user-invocable: false
```

Lars puts the first line in the release skill and the second in the naming skill.